**`UserSearchInputSchema` in the mcp-builder complete example**

`UserSearchInputSchema` is the Zod schema that validates tool input in the complete example server of the mcp-builder skill's v1 Node/TypeScript MCP guide (anthropics/skills). The server targets a made-up Example Service, and the guide is only for projects already on v1 of `@modelcontextprotocol/sdk`. The closing `.strict()` forbids extra fields. Shown without its `.describe()` calls:

```typescript
enum ResponseFormat {
  MARKDOWN = "markdown",
  JSON = "json"
}

const UserSearchInputSchema = z.object({
  query: z.string()
    .min(2, "Query must be at least 2 characters")
    .max(200, "Query must not exceed 200 characters"),
  limit: z.number().int().min(1).max(100).default(20),
  offset: z.number().int().min(0).default(0),
  response_format: z.nativeEnum(ResponseFormat)
    .default(ResponseFormat.MARKDOWN)
}).strict();
```